**Am I right that `elicitation_dialog` fires when Claude Code asks me to log in?**

No, that matcher concerns MCP tools, not logins. According to the hooks reference of the claude-automation-recommender skill in the claude-code-setup plugin, `elicitation_dialog` triggers when an MCP tool needs input. MCP servers are the external integrations that Claude Code connects to, and a matcher is the value that filters a Notification hook by notification type.

The matcher related to authentication is `auth_success`. It triggers when authentication succeeds, so it marks a successful result rather than a request to sign in. Use `elicitation_dialog` for an alert that an MCP tool is waiting on you, and `auth_success` for an alert that authentication went through.